Before deleting a block from the prompt of a Claude-powered app during eval hill-climbing, state which cases will probably get worse; a list of cases that should recover is only half of the proposal. A block may be stopping a mistake or quietly making something possible, and neither effect appears as an action the model takes. The limit comes from the evidence being read: eval transcripts capture only what a block visibly causes.